**Letting an MCP server run an agentic loop on the client's tokens**

An agentic loop driven by a Model Context Protocol (MCP) server, using the client's tokens while the user keeps supervising, needs a way for the server to offer tools in a sampling request. The proposal SEP-1577 (created 2025-09-30) provided it through two new params on `sampling/createMessage`: one holding tool definitions with JSON schemas, named `tools`, and another named `toolChoice`. Later protocol changes appear in the current MCP specification and its changelog, not in SEP-1577.